Over a long weekend, a brewery's agent for consolidating batch logs stopped partway and waited for someone to approve a step. The developer's quick fix was a loop that said yes to whatever came up.

That loop should go. The pause comes from the permission policy in Claude Managed Agents (beta, `anthropic-beta: managed-agents-2026-04-01`). `permission_policy` is an object with a `type` field, not a bare string, and the brewery's agent sets it in the `default_config` of the built-in toolset:

```json
{
  "type": "agent_toolset_20260401",
  "default_config": { "permission_policy": { "type": "auto" } },
  "configs": [
    { "name": "web_fetch", "enabled": false },
    { "name": "web_search", "enabled": false }
  ]
}
```

Under `auto`, a tool call can pause until it is approved. When a run is unattended, as on that weekend, the safe reply to a paused call is `deny`. Replying `allow` to every paused call is never appropriate, so the developer replaces the blanket yes with `deny` for runs that nobody is watching.